**Authenticating an organization listing with a bearer token**

A compliance API key can be sent as a bearer token, that is, placed after the word `Bearer` in the `Authorization` header. With the key stored in `ANTHROPIC_COMPLIANCE_API_KEY`, the following command retrieves the organizations under the parent organization:

```bash
curl https://api.anthropic.com/v1/compliance/organizations \
    -H 'anthropic-version: 2026-10-21' \
    -H "Authorization: Bearer $ANTHROPIC_COMPLIANCE_API_KEY"
```

A 200 response is JSON containing `data`, `has_more` and `next_page`. The operation being called here is List organizations, part of the Compliance API in the Claude API.